**Retrying a turn whose stream was cut off**

When a streamed response on a message thread (a beta feature of the Claude API) breaks off early, nothing is sent again until your code acts. The SDK thread helper has saved the completed blocks plus any text received, and you have two choices. Sending your next message makes the helper open a new thread with a create request that holds the entire conversation. Repeating the interrupted turn takes an empty call to the sending method, with no messages given: `send_message()` for Ruby, `Send()` for Go and C#, and `send()` elsewhere.